Five webhook-started sandbox providers in anthropics/claude-quickstarts, the Cloudflare Worker demo among them, share one setup directory: `managed-agents/self-hosted-sandboxes/webhook-demo/`. A single setup run there therefore covers any of them. That run creates a self-hosted environment declared in `environments/webhook-demo.yaml` and a demo agent declared in `agents/webhook-demo.md`, after displaying a plan and waiting for approval, and writes both IDs to `claude-lock.json`. The command that does it is:

```sh
ant apply .
```